**Asking about another channel without posting in it**

When a question is half-formed or the answer matters only to you, you can ask it in your own Slack channel and simply name the public channel it concerns, such as #product-feedback. Claude Tag (Claude in Slack) can answer because its Slack search reaches public channels in the same workspace. What comes back is based on what the search finds. Access to the named channel's complete history requires that Claude be a member there too.